"Do we have to ask it to reason first?" a new hire asks about a warehouse shift-scheduling tool. The TypeScript call to Claude Opus 5.6 contains only a model, a token limit and a message.

```typescript
const stream = client.messages.stream({
  model: "claude-opus-5-6",
  max_tokens: 64000,
  messages: [{ role: "user", content: "Balance next week's shifts" }],
});
```

No extra line is required. On the Claude API, Claude Opus 5 and later and Claude Sonnet 5 and later run adaptive thinking when the `thinking` parameter is left out entirely, the same mode as `thinking: {type: "adaptive"}`. That default is specific to those Opus and Sonnet generations; for Opus 4.6 or Sonnet 4.6, write `thinking: {type: "adaptive"}` in the request.

Seeing the reasoning is a separate matter. On Opus 5 and later and Sonnet 5 and later, thinking text is empty unless the request opts in with `display: "summarized"`.